# Acceptance test: confirming that self-hosted Claude Managed Agents sandboxes now use `runc`

**Change under test.** An existing Kubernetes install was moved to `runc`, the standard container runtime, under which agents' commands share the node's kernel. The sandbox nodes were reserved and the `runc` RuntimeClass was created. These values were added to `cma-values.yaml`, the sandbox values file, to point sandboxes at that class:

```yaml
runtimeClass:
  name: runc
  create: false
```

The change was applied from the top directory of the archive for the server's release:

```bash
helm upgrade cma kubernetes/chart --namespace cma -f cma-values.yaml --wait
```

**Amazon EKS notes.** There, `create: false` keeps the chart from creating a class of its own, and the upgrade removes the `gvisor` class. The upgrade therefore belongs after you have finished with the sessions that use `gvisor`.

**Precondition.** Run a session, which starts a sandbox pod to inspect.

**Test 1: the class.**

```bash
kubectl get runtimeclass runc
```

The test passes when the handler is `runc`.

**Test 2: the pod.** The selector `anthropic.com/role=sandbox` picks out sandbox pods in the `cma` namespace, and the custom columns give each pod's name, runtime class and node.

```bash
kubectl -n cma get pods -l anthropic.com/role=sandbox \
  -o custom-columns=NAME:.metadata.name,RUNTIME:.spec.runtimeClassName,NODE:.spec.nodeName
```

Find the session's pod. The test passes when `RUNTIME` reads `runc` and `NODE` names one of the sandbox nodes.